**Cache pre-warming in the Anthropic Python SDK**

Pre-warming writes a system prompt to the Claude API prompt cache ahead of user traffic. Define `SYSTEM_PROMPT` once, with the `cache_control` breakpoint on its text block, and pass it to both calls. The warming call uses `max_tokens=0` and a placeholder message; the real call keeps the same model, uses a normal budget and carries the user's message.

```python
client = anthropic.Anthropic()

SYSTEM_PROMPT = [
    {
        "type": "text",
        "text": "You are an expert software engineer with deep knowledge of distributed systems...",
        "cache_control": {"type": "ephemeral"},
    }
]

client.messages.create(
    model="claude-opus-5-6",
    max_tokens=0,
    system=SYSTEM_PROMPT,
    messages=[{"role": "user", "content": "warmup"}],
)

response = client.messages.create(
    model="claude-opus-5-6",
    max_tokens=1024,
    system=SYSTEM_PROMPT,
    messages=[{"role": "user", "content": "How do I implement a binary search tree?"}],
)
```